Luca is building a chat-style transcript view for a travel agency's booking assistant. The customer's side already renders, and he assumes that the assistant's replies will need a second parser.

One function can handle the text of both sides. The List Events endpoint of the Claude Managed Agents beta API (`GET /v1/sessions/{session_id}/events`) returns the agent's reply as an `agent.message` event, in the same shape as the `user.message` event that holds what the customer wrote. It has an `id`, a `processed_at` timestamp, a `type`, and a `content` array of text blocks:

```json
{
  "id": "sevt_011CZkZHPq1jCdq5mbRTjiVn",
  "content": [{ "text": "Let me look up order #1234 for you.", "type": "text" }],
  "processed_at": "2026-03-15T10:00:00Z",
  "type": "agent.message"
}
```

Luca reads `text` from each block and checks `type` to decide which side of the transcript the message belongs on.